**Q: How do I give Claude one Claude Tag Bundle across our entire Slack workspace with the Python SDK?**

Create a workspace target for the Bundle, which is a named set of access with a `capp_` ID. Look up the workspace's `slws_` ID through List Slack Workspaces, then send it with the type `slack_workspace`:

```python
client = anthropic.Anthropic()

target = client.beta.organization.claude_tag.bundles.targets.create(
    "capp_011CZkZjLP1cWxj5EtMmdgbq",
    target={
        "type": "slack_workspace",
        "slack_workspace_id": "slws_011CZkZnWa7xPc3uJfZe5LgT",
    },
)

print(target.id)
```

The Bundle then reaches the workspace's channels, public ones too. This call is part of the beta Claude Tag API, offered only to Claude Enterprise organizations, and it requires an Enterprise Admin API key with `write:claude_tag`.